A newly promoted quality engineer has bad parts spread across several places and no idea yet what caused the defect. She asks whether action should wait for the investigation, and what her team should be handed in the meantime.

According to the `ncr-writeup` skill in Anthropic's Claude for Manufacturing plugin, containment happens before anyone knows the root cause, and the point is "to stop the bleeding." In the nonconformance report (NCR), Claude is told to recommend containment for each location. Each entry has an action, an owner left blank for assignment, and an `urgency` of `immediate`, `same_day` or `routine`. The table is sorted by urgency, not by where the parts happen to be easiest to find. The engineer can work down from the top and fill in a name beside each action.